**Debugging question: our Claude API agent ran straight into our cutoff without wrapping up. Shouldn't it have seen the limit coming?**

Not if the cutoff was a stop. Limits on a Claude task come in two kinds, separated by who acts on them. A stop is enforced from outside the model, either by your application's code or by the API, and Claude has no view of it, so it can't plan around it. A signal is a count you put in front of the model, such as elapsed time or a task budget, which it can read and pace itself to. Nothing enforces a signal. Your cutoff sounds like a stop. To give Claude a chance to finish first, show it a matching signal and keep the stop in place.